**I've been poking around the Sentry plugin in Claude Code, and I figured /seer was the only command, so I'd have to phrase a full question even to see one project's latest issues. True?**

No, the Sentry plugin for Claude Code has a separate command for that job. `/getIssues` retrieves recent issues from a specific project, and it takes this form:

```
/getIssues [projectName]
```

Here `[projectName]` stands for the name of the project whose issues you want. The `/seer` command is the one meant for natural language queries, while `/getIssues [projectName]` needs the project's name and returns that project's recent issues.